Code execution serves as the engine for dynamic filtering in the Claude API's web search and web fetch tools. In dynamic filtering, Claude filters results inside the code execution environment, so the filtering is done before anything reaches the context window. No extra setup is needed: when dynamic filtering runs, the API automatically provisions the code execution that the request needs, and the code execution tool does not have to be added for that purpose.